The URL is correct; Jonas, a freelance developer, has checked it three times. He pasted the address of his client's repository into a Claude project, and Claude still cannot open it.

With Claude's GitHub integration, a valid URL that Claude cannot access most likely points to a private repository. The fix is to follow the link to the Claude GitHub App, and what Jonas does there depends on his role. If he is a GitHub administrator, he can grant access himself and choose between letting Claude access all repos or only specific ones, such as the single repository he was hired to work on. If he lacks the necessary permissions, he can send a request to the administrators of the GitHub organization from the same place. Retyping the address is unlikely to help when the cause is missing access.